A 400 error comes back from the Claude API when a request to Claude Opus 5.5, Claude Opus 5.6 or Claude Sonnet 5.6 tries to switch thinking off with `disabled` or to give it a budget with `budget_tokens`. These models allow no mode other than adaptive. Either drop the `thinking` parameter, which yields adaptive on them, or write it out, as in this TypeScript fragment:

```typescript
thinking: { type: "adaptive" }
```